The BUG rule in the Claude Code Migration Kit's RULEBOOK.md template covers cases where the original code's behavior is itself defective, such as malformed output or a crash. The port reproduces the defect bug-for-bug and marks the site `BUG(port):` with a repro, because behavior matching in Step 6 asserts the defective output. Fixes ship only in a flagged post-parity change. In the template's words, "The port's job is fidelity; improvement is a separate, reviewable commit."